Running `curl` from her laptop proves that the approval service at a sportswear brand answers, but the engineer who deployed it wants proof that Anthropic itself can reach it and read the reply.

The service is an AI security server for Inference hooks, the Claude Enterprise-only feature through which Anthropic requests allow or deny verdicts from your HTTPS service. The end-to-end check runs through the organization's administrator. She hands over the server's public `https://` URL, the administrator sets it as the endpoint, and the administrator then tests the connection. The **Test connection** result shows the verdict that her server sent back. For a starter server that always returns `{"action": "allow"}`, she should see an allow verdict reported. Such a starter also accepts unsigned requests, so signature verification has to be in place before enforcement.